Compile time rises with schema complexity, so the Claude API bounds how complex the JSON schemas in a structured outputs request can be. An agent developer with several hundred tools might ask how many can use strict tool use in one request. The answer is 256 tools with `strict: true` per request, which is the only explicit limit. Internal limits on compiled schema size apply on top of it, and Claude 5.5 and earlier models differ in some rules and limits.